A developer building a meeting-notes agent on Claude Managed Agents on Amazon Bedrock runs Terraform from her laptop, and the provider stops. Her shell still exports a Bedrock bearer token from earlier experiments, and she is signed in to AWS as her personal IAM user.

Two conditions apply to the Anthropic Terraform provider (`anthropics/anthropic`, in beta) when its block sets `platform = "bedrock"`. First, the provider stops while the environment variable `AWS_BEARER_TOKEN_BEDROCK` is set, so she clears it:

```bash
unset AWS_BEARER_TOKEN_BEDROCK
```

Second, Terraform should run as an IAM role rather than an IAM user. She therefore switches from her personal user's credentials to a role's before running Terraform again. A pipeline that deploys the same configuration needs both conditions met as well.